**I downloaded my Claude Design project as a backup, so my conversations with Claude and my team's comments are safe in there, right?**

No. Downloads from standalone Claude Design (claude.ai/design) don't include chats or comments. Moving the project to Claude doesn't bring them along either: your chats with Claude, and comments on your projects and design systems, stay behind in the standalone version. That version closes on December 14, 2026, and they are deleted some time afterward. If a chat holds a decision you want to remember, or a comment thread has feedback you still need, save it yourself before the closing date.